**Removing a kept Claude Code session without losing its commits**

Suppose Claude Code kept a background session because its worktree has two unpushed commits on `claude/fix-login`, and you want both the commits saved and the session gone. Push the commits first, so that they appear on a remote-tracking branch such as `origin/claude/fix-login`. With the work now on a remote, try the deletion a second time by running `claude rm <id>` with the session's ID.